**Nothing changed after enabling the request-level field**

A developer adds a cache setting to the Claude API request as a whole and sees identical caching behavior afterward. The likely cause is an explicit `cache_control` marker already sitting on the final content block with an equal lifetime, for instance 5 minutes in both places or 1 hour in both. Had the lifetimes disagreed, the API would have answered with a 400 instead. When the TTLs agree on that final block, automatic caching (the top-level `cache_control` field) is simply a no-op.